`org_cowork_enabled` and `org_cowork_disabled` are two activity types in the Claude Compliance API activity feed, which is read with `GET /v1/compliance/activities`. The first, whose object is named `OrgCoworkEnabled`, records that Cowork was enabled for an organization. The second, `OrgCoworkDisabled`, records that Cowork was disabled. Each object has two optional fields, `previous_value` and `current_value`, and either field holds a boolean or null when it is present.